Why can a Go loop print from every event of a streamed tool run without producing stray output? On the streaming tool runner, a beta helper in the Claude API Go SDK that runs Claude's tool calls, non-text events carry an empty value in the field being printed, `event.Delta.Text`. A program that also wants the final message of the run waits until iteration is done and calls `runner.LastMessage()`.

```go
for events, err := range runner.AllStreaming(ctx) {
    if err != nil {
        log.Fatal(err)
    }
    for event, err := range events {
        if err != nil {
            log.Fatal(err)
        }
        fmt.Print(event.Delta.Text)
    }
}
message := runner.LastMessage() // after the loops
```